**Identification key: which Files API response shape am I receiving?**

The Claude Files API has left beta and takes no beta header, but requests carrying `anthropic-beta: files-api-2025-04-14` still work and return the older shapes. Migration is optional, so both forms are in use. One file list response identifies which one a client gets.

**A. The response has `data`, `has_more`, `first_id` and `last_id`.** The beta header is being sent. Pagination uses `before_id` and `after_id`, uploads must state `Content-Type` on the file part, and file objects have no `expires_at`.

- *You never set that header?* Check the SDK namespace. Earlier releases attach it to calls through `client.beta.files` even when no beta names are passed. In Python the behavior changed in 1.2.0 and in TypeScript in 0.122.0. Calling `client.files` avoids it, and keeping `client.beta.files` works for migration only on releases that no longer send the header.

**B. The response has `data` and `next_page`.** The header is absent. Pass `next_page` back as the `page` query parameter, use the SDK's auto-pagination helpers, or look up as many as 100 `ids[]`. Sending `before_id` or `after_id` returns a 400 error, except on requests that carry `anthropic-beta: managed-agents-2026-04-01`, where `GET /v1/files` still accepts them. `Content-Type` is optional and is detected when left out, and `expires_at` is always present.

**Why the shape matters for expired files.** A file past its `expires_at` can remain in lists, with readable metadata, for up to 30 days, yet a Messages request that references it fails before inference. Filtering such files depends on comparing `expires_at` to the current time, and only shape B supplies that field.